Before reading break numbers for a Claude API integration, a reviewer should know where they were gathered. Whether the opt-in controls for preserved thinking can be used depends on the platform. For that reason it helps that the write-up states early which platform and which model (Claude Haiku 5.5, for instance) are involved and whether the check on earlier `thinking` blocks is enforced. A preserved-thinking migration report puts those three items first, along with the scope, the traffic classes and the quality bar.